A platform engineer at a research firm wants interns to see a shorter list of models in the Claude Office add-in than senior staff do, and wants some features turned off for them. She has already set tokens on individual accounts and hopes to do the same here.

On Anthropic's Entra app, only eight keys work as per-user extension attributes, and these are not among them. The `update-user-attrs` command of the `claude-for-msft-365-install` plugin says that other settings that vary per user go in the response of a bootstrap endpoint, a service she hosts that returns config to the add-in. That covers `available_models`, `disabled_features`, `azure_api_key`, `inference_headers`, `gateway_api_format` and the `otlp_*` telemetry keys.

The endpoint's address, `bootstrap_url`, goes in the manifest as one value for everyone. Her endpoint tells an intern from a senior researcher by the Entra token that it validates. The `/claude-for-msft-365-install:bootstrap` command covers this setup.